**Tool-call hook events**

`PreToolUse`, `PostToolUse`, `PostToolUseFailure` and `PostToolBatch` are the Claude Code hook events that surround tool calls. `PreToolUse` fires before a tool call executes and can block it. `PostToolUse` fires after a call succeeds, while `PostToolUseFailure` fires after a call fails. `PostToolBatch` waits for a full batch of parallel tool calls to resolve and fires before the next model call. This hook formats files after successful edits:

```json
{
  "hooks": {
    "PostToolUse": [
      {
        "matcher": "Edit|Write",
        "hooks": [{ "type": "command", "command": "f=$(jq -r '.tool_input.file_path') && npx prettier --write --ignore-unknown \"$f\"" }]
      }
    ]
  }
}
```